The `bar-prep-questions` skill in Anthropic's claude-for-legal repository (Law Student plugin) instructs Claude to classify every question by the body of rules that applies and to state it. General, federal or majority-rule questions take the Uniform Bar Exam (UBE) or majority rule as the correct answer; this group covers MBE-style questions, federal courts, the FRE, the FRCP, constitutional law and the common-law core. Jurisdiction-specific questions take the rule of the student's jurisdiction; examples are CA PR (professional responsibility), CA Evidence, community property, the LA civil code and NY Law Exam topics.